**New to plugins here. If my process takes several slash commands, how can the second one know what the first one did?**

Have the first command write its state to a file, and have later commands read that file. The `advanced-workflows.md` reference of the command-development skill, in the plugin-dev plugin of Anthropic's `claude-plugins-official` repository, calls this a state-carrying workflow: Claude Code slash commands that maintain state between invocations. In its deployment example, an initialization command saves `.claude/deployment-state.local.md`, and the next command, `/deploy-test`, reads that file before continuing. The reference lists four benefits of the pattern: persistent state across commands, clear workflow progression, safety checkpoints, and resume capability.